**Claude won't answer in a Slack channel because of guests. Any fix that doesn't touch org settings?**

Yes. Either remove the guests from the channel or move the conversation to a channel that has none. Neither option changes a Claude Tag setting, so no other channel is affected.

To find the guests, open Channel details -> Members in Slack and filter by "guests". Even one guest account triggers the refusal while **How should Claude work in channels with guests** is set to **Restrict**, the default. Removing the guests also restores workspace search, which Claude can't do from a channel that includes guests. To confirm the fix, mention Claude in the channel and check that it replies.